An administrator who wants to use a customer-managed key or turn off Anthropic Human Review on Anthropic-managed storage needs Enterprise Data Controls, the Claude Platform offering that contains those two options. The route to it is shared with Enterprise Frontier Safeguards (EFS), Anthropic's beta Zero Data Retention offering for eligible organizations. One set of terms names both offerings, and accepting it gives both, although EFS access goes only to organizations that don't process protected health information. The administrator should look for the EFS and Enterprise Data Controls terms.